**Q: I just turned on auto mode in Claude Code. What decides whether a command is safe to run, and where does that check happen?**

A classifier makes that call. In Claude Code's auto mode, actions such as shell commands and network requests are checked by the classifier before they run.

Where the check happens depends on your setup. Wherever server-side checks are on, the server performs most of the checks as part of the model requests your session is already making. If the server's checks aren't reaching your session, Claude Code makes its own classifier requests instead. Those count toward your token usage unless the API has stopped accepting them.